A flashcard generator for language students sometimes receives an empty or very short reply where a JSON deck should be. The developer rules out the length limit, because the text that came back is nowhere near it, and starts rewriting the prompt.

The response's `stop_reason` field is the better evidence. With structured outputs on the Claude API, a response cut off by the token limit carries `stop_reason: "max_tokens"`, and it can stop before it reaches that limit. Its output might be short, empty or incomplete, and might not match the schema. A small reply therefore doesn't clear the limit as the cause.

The app should skip parsing and retry with a higher `max_tokens`. In Python, where `response` comes from `client.messages.create`:

```python
if response.stop_reason == "max_tokens":
    print("Cut off: retry with a higher max_tokens")
```